**Q: I'm on call and inherited a transcript job. All its local session requests to the Compliance API, even the list, answer `Local sessions are not available.` Do I clear the pending work?**

Leave the queue intact. When every call for local sessions (sessions on users' machines) returns that 404, including `GET /v1/compliance/apps/sessions/local`, the endpoints are unavailable to your parent organization. The response says nothing about the individual IDs. Keep the queued session IDs and retry them on the next scheduled run, since the condition can be temporary.

Record the `request-id` response header from a failing call. If the response persists, contact your Anthropic representative and include that value. No key, scope, or setting on your side changes the result.